**List User Profiles on Google Cloud (Anthropic managed)**

On Google Cloud (Anthropic managed), the Claude List User Profiles call goes to `claude.googleapis.com`. The path names the project from `ANTHROPIC_GOOGLE_CLOUD_PROJECT`, continues with `locations/global/claudeOrganization/invoke`, and ends in `/v1/user_profiles`. The bearer token in the `Authorization` header is produced by `gcloud auth application-default print-access-token`, and the version header is `anthropic-version: 2026-10-21`.

```bash
curl https://claude.googleapis.com/v1/projects/$ANTHROPIC_GOOGLE_CLOUD_PROJECT/locations/global/claudeOrganization/invoke/v1/user_profiles \
    -H 'anthropic-version: 2026-10-21' \
    -H "Authorization: Bearer $(gcloud auth application-default print-access-token)"
```